**Which beta header goes with which form of fallbacks?**

*We've been sending `server-side-fallback-2026-06-01` with a list of fallback models in our Claude Messages API calls. Can I keep that header and change the body to `"fallbacks": "default"`?*

No, the scalar form needs the newer header. The `fallbacks` parameter, a beta feature that re-runs a refused request on another model, comes in two shapes with different `anthropic-beta` requirements:

- The array form, such as `"fallbacks": [{"model": "claude-opus-4-8"}]`, works with either `server-side-fallback-2026-06-01` or `server-side-fallback-2026-07-01`.
- The scalar form, `"fallbacks": "default"`, requires `server-side-fallback-2026-07-01`.

Since `server-side-fallback-2026-07-01` covers both shapes, switching to it lets you use either. Copy the date exactly, because any other `server-side-fallback-*` value gets a 400.